After a firewall change at a hotel, the lobby's concierge tablet stops getting answers. The Go service behind it checks each failure for `*anthropic.Error`, finds no match, and records nothing useful.

That type only covers cases where the Claude API replied with a non-success status code. In the Anthropic Go SDK, errors that don't come from the API have other types. When the SDK can't connect, for example, `errors.As` finds a `*url.Error`, and that error might wrap a `*net.OpError`. A second branch lets the service tell network trouble from an API rejection:

```go
var apierr *anthropic.Error
var urlErr *url.Error
if errors.As(err, &apierr) {
	// the API returned an error status
} else if errors.As(err, &urlErr) {
	// for example, the SDK couldn't connect
}
```

The `*net.OpError` isn't always there, so code should check before relying on it.